The `actor` field of a Claude Code Analytics API record identifies the user or API key that performed the Claude Code actions. Its `type` takes one of two values. A `user_actor` comes with an `email_address`, while an `api_actor` comes with an `api_key_name`. The excerpt below shows the user form.

```json
"actor": {
  "type": "user_actor",
  "email_address": "developer@example.com"
}
```